**Q: What happens if I rename a property in my tool's schema and forget to update the sample inputs? Will the API catch it?**

Usually, but don't count on it. When an entry in `input_examples`, the sample inputs on a tool definition, is invalid against the tool's `input_schema`, the Claude API usually returns a 400. The check is not guaranteed. For example, it may not run when the schema uses `pattern`.

Suppose a weather tool's required property changes from `location` to `city` and the example still reads `{"location": "New York, NY"}`. That example now lacks a required field. You may get a 400, or the request may go through with the stale example. Validate every example against `input_schema` yourself, and repeat the validation whenever the schema changes.